**Q: After my Claude Managed Agents loop breaks on an idle event, can I mark the job "finished" in my database every time?**

Not every time; look at the `stop_reason` first. Apart from `requires_action`, which does not end the loop, the stop reasons on a `session.status_idle` event fall into two groups: terminal reasons, and `budget_reached`. Your client breaks out of its event loop for both groups.

The difference comes after the break. `budget_reached` is not terminal, because the session can still resume, though only when its budget is changed or removed. Give it a separate status in your database, such as "paused for budget," so that a resumable session is not filed with the ones that ended for a terminal reason.